Which SSH hosts a Claude Desktop user may reach, after the device has moved from its managed profile to an Enterprise Admin Console organization, depends on timing and on the console. Between a launch and the download of the console's configuration, the host list in Claude Code's managed settings on the device governs. After the download, the console's own list governs, and the Claude Code list remains the fallback only when the console's value is **Not set**. The key behind each of these lists is `sshHostAllowlist`.